**Can I use `thread_id` from a Compliance API remote session's `slack` object as a unique key for Slack threads?**

Only together with `channel_id`, because `thread_id` is unique only within its channel. In the `slack` object that `GET /v1/compliance/apps/sessions/remote` returns for a Claude Tag session, `channel_id` is Slack's identifier of the channel, such as `C0456EFGH`, or of the direct message, such as `D0789JKLM`. The `thread_id` field is the `ts` of the thread's first message, such as `1700000000.000100`; Slack and the Activity Feed call that value `thread_ts`.

Your key also has to allow for a missing thread: `thread_id` is null when the conversation is a whole channel or a whole direct message.